Three teammates sign in to Anthropic's API in three ways, and the one setting up a shared notebook asks whether each of them needs to edit the code to pass in credentials.

For the knowledge-wiki quickstart in the anthropics/claude-quickstarts repository, no edit is needed, because authentication follows the standard Anthropic credential chain. The client is constructed with no credential arguments and picks up whichever of these applies to the person running it:

- `ANTHROPIC_API_KEY`, set in the environment or in a `.env` file in the quickstart's folder, `managed-agents/knowledge-wiki`.
- An `ant auth login` profile, from the `ant` CLI at version 2.0 or later.
- Workload Identity Federation.

The same notebook, `distill_documents_into_knowledge_wiki.ipynb`, therefore serves the teammate with a key, the one with a CLI profile and the one using federation.